Owen runs a peer tutoring group in biology. Members keep asking how to work with AI well, and he has been handing out scattered tips that cover speed but ignore honesty and risk. He wants one shared structure to point them to.

Claude Academy's AI Fluency for Students course provides one. Learners who complete it come away with a framework called the 4Ds, intended for thoughtful AI interactions that are effective, efficient, ethical and safe.

Those four qualities cover the gap in Owen's tips. Effective and efficient concern getting useful results without waste, while ethical and safe bring in the issues his advice left out. He can suggest that tutors take the course to learn the 4Ds framework, so the group shares a common vocabulary when a student asks for guidance on using AI.